**Q: We don't display thinking at all. Our backend just waits for the answer text. Does the change to thinking summaries in Claude Sonnet 5.6 touch us?**

It can, through timeouts. Thinking is always on in Claude Sonnet 5.6, even in requests that don't ask for it, and each thinking summary arrives only after the reasoning ends. A client that waits for text has to keep waiting for as long as Claude is thinking.

Any application that calls Claude Sonnet 5.6 through such a client needs to avoid timing out during that period. The same caution applies to applications that use LiteLLM. Before you switch your backend to `claude-sonnet-5-6`, check that it tolerates the wait while the model thinks.